**Moving text generation costs from an MCP server to the client**

Someone has to pay for the tokens used when a Model Context Protocol (MCP) server needs generated text. If the developer wants that bill to land on the MCP client and not on the server, the client has to be the one that calls Claude and takes responsibility for the generation. The MCP feature that arranges this is sampling, where the server requests the model call and the client makes it and pays for the token usage.